`chatSessionRetentionDays` also governs a deleted chat's live artifacts (interactive pages), designs, and decks in Claude Desktop on third-party (3P) 20.10192.0 or later. One that the user or Claude opened or changed within the period survives automatic deletion of the chat, and goes once untouched for that period. A scheduled task's run that is due or under way extends this by up to 30 days. From 20.12914.0, the same 30-day limit covers a run that fails or starts without a task folder or the bootstrap server's settings, until a run of that task ends well. Versions before 20.10192.0 delete the artifact with the chat.